**Q: What does the Zoom plugin's sample handler pull out of a `recording.completed` request, and what does it send back?**

In the Recording & Transcription guide of the partner-built Zoom plugin (Anthropic's knowledge-work-plugins repository), the request body carries `event` and `payload`. When `event === 'recording.completed'`, the handler reads `uuid` and `recording_files` from `payload.object` and loops over the files. It then replies with `res.status(200).send()`, which sits outside the `if` block:

```javascript
app.post('/webhook', async (req, res) => {
  const { event, payload } = req.body;

  if (event === 'recording.completed') {
    const { uuid, recording_files } = payload.object;

    for (const file of recording_files) {
      if (file.file_type === 'MP4') {
        await downloadRecording(file, uuid);
      }
    }
  }

  res.status(200).send();
});
```

This version passes `MP4` files and the meeting `uuid` to `downloadRecording`, a helper that streams the video to disk.